A Linux container that Anthropic hosts is available to Claude Platform developers as a sandbox through Claude Managed Agents, the prebuilt agent harness. Teams that prefer to host the sandbox themselves can stay with Claude Managed Agents too, because a self-hosted sandbox is its second option. Developers who run their own agent loop directly on the Messages API are in a different position and must provide the sandbox on their own.